**Worked example: one feature, three ways to turn on fast mode**

A developer ships a code assistant built on Claude Opus 5.5 and wants fast mode, which generates output tokens faster with the same model. The assistant runs in three places, and each one is configured differently.

**Messages API on the Claude API.** The request includes `speed: "fast"`. Without that opt-in, fast mode is not used.

**Managed Agents.** The same value, `speed: "fast"`, belongs on the agent's model object.

**Claude in Microsoft Foundry.** The developer first sends `speed: "fast"` to an existing `claude-opus-5-5` deployment and gets an error. Claude Opus 5.5 does support fast mode, but a Foundry deployment refuses any `speed` value that the deployment itself does not support. The working setup sends requests to a deployment of `claude-opus-5-5-fast` with `speed` left out, since the deployment fixes the speed. The matching IDs for Claude Fable 5.2 and Claude Mythos 5.2 are `claude-fable-5-2-fast` and `claude-mythos-5-2-fast`.

Later the developer considers other models. Claude Opus 5.6 offers fast mode on Claude Models on Google Cloud (Anthropic managed) and Claude Models on Google Cloud (Google managed). Claude Opus 5 offers it as a research preview. Before switching, the developer checks that the model has fast mode on the target platform and whether its Messages API requests need the `fast-mode-2026-02-01` beta header, which some models require.